**Who does what: owner, member, and developer roles for chat and session tags**

Chat and session tags label chats, Claude Code sessions, and Cowork sessions that sit outside claude.ai projects. Usage and Cost Analytics API reports that count them are in beta for eligible Claude Enterprise organizations, under the beta header `analytics-usage-cost-2026-08-24`. Three roles each contribute a piece.

**The owner enables the tag.** In claude.ai, the owner goes to https://claude.ai/admin-settings/tags, which is the tags page, and picks **Optional** or **Required** for the tag's **Chats and sessions** setting. The report requires a tag configured in one of these two ways.

**Members apply the tag.** With that setting in place, a member can tag a chat or session that isn't in a project.

**The developer requests the report.** Access, a tag key, and an Analytics API key must be ready, the same three items that a report by project tag needs. Nobody has to tag a project first. The developer stores the Analytics API key in `ANTHROPIC_API_KEY` and runs a request like this one, which uses the Python SDK to cover December 2026:

```python
import anthropic

client = anthropic.Anthropic()

rows = client.beta.organization.analytics.cost.list(
    starting_at="2026-12-01T00:00:00Z",
    ending_at="2027-01-01T00:00:00Z",
    group_by=["tags.claude_apps[cost_code]"],
    limit=1000,
)
```

The result is December's cost for each `cost_code` value across projects, chats, and sessions. The developer substitutes the organization's tag key for `cost_code`, and leaves `claude_apps` exactly as it is written.